Halfway through the afternoon, the first attempt to bring up the server for a tile importer's customs-paperwork agent ends in an error. The developer fixes the cause and reaches for the up arrow to repeat the command.

One step comes first. When a first `helm install` of a self-hosted Claude Managed Agents chart fails, run `helm uninstall` for that release before installing again. Here the release is `cma-server`.

After the uninstall, he repeats the install from the top directory of the extracted release archive. The server chart is at `kubernetes/server/chart`, it goes into the namespace `cma-server`, and it reads the registry, database address and other settings from `cma-server-values.yaml`:

```bash
helm install cma-server kubernetes/server/chart --namespace cma-server -f cma-server-values.yaml --wait
```